Dust redesigned the execution loop of its AI agents to support up to 24 tool calls per run. Earlier models had produced truncated or unreliable results past a handful of tool calls, and Dust raised the limit once Claude could chain many steps accurately (Anthropic's case study names no version). CTO Stanislas Polu explained: "Our existing defaults, three tools per run with a maximum of eight, were too restrictive. The model would hit the tool limit and produce truncated results."